**Asking Claude Tag about a public channel from a DM**

A DM with Claude Tag (Claude in Slack) can answer questions about a public channel when you name that channel:

```text
summarize the last week of #product-feedback
```

Claude's Slack search covers the workspace's public channels equally from a DM and from a channel, so the DM keeps the answer private but does not extend Claude's reach. One exception applies: workspace search is unavailable in channels that include guests. In that situation, ask from a DM or from a channel without guests.